Caylent Accelerate, an agentic delivery system from the AWS consultancy Caylent, sped up database migrations for a healthcare IT provider and a data services firm. According to Anthropic's Caylent case study, the healthcare IT provider's migration was completed 73% faster. The data services firm's migration was completed 75.7% faster, and that firm saved 2,374 engineering hours.